**Q: Git normally asks for my login when it needs one. So why does Claude Code show "terminal prompts disabled" while it follows up on my pull request?**

Git needed a sign-in for the remote and had no way to ask you for it. That is what `terminal prompts disabled` and `Cannot prompt because user interactivity has been disabled` both mean during a watch, the ongoing work on a pull request that `/ship` or `/steward` starts. The fix is to save a sign-in that git can use without asking. Open a second terminal in your checkout and run the shell commands there, which depend on the message and host. For `terminal prompts disabled` on GitHub, run `gh auth setup-git`. Running it, or setting up a credential helper, ends the watch, and typing `/steward` restarts it.